**Is the problem the shape or the thinking?**

Henrik writes grant applications for a community theater and has two complaints about his drafts from Claude. One draft runs too long and lacks a budget paragraph. Another is tidy but builds on the first idea that came up, without weighing alternatives.

These complaints call for different prompt additions. Quality guidelines, a list of qualities the output should have, control what the output looks like. Process steps, a sequence for Claude to follow, control how Claude arrives at that output. The distinction comes from Claude Academy's Claude with Amazon Bedrock course.

For the long draft, Henrik adds guidelines such as "keep under 800 words" and "include a budget paragraph." For the shallow one, he adds steps: brainstorm three arguments for funding, pick the strongest, outline it, then write. When a draft has both problems, he can include both lists in one prompt.